The team behind a restaurant inventory forecaster gets its SPIFFE workload identities from a commercial vendor. Looking at examples for the Claude API, the developer finds SPIRE settings such as `jwt_issuer` and cannot tell which steps carry over to the vendor's product.

Anthropic's Workload Identity Federation works with any SPIFFE implementation that emits OIDC-compatible JWT-SVIDs, which are signed identity tokens. The SPIRE configuration steps are specific to SPIRE. For another issuer, the developer follows the vendor's own documentation to configure the OIDC discovery endpoint and the retrieval of JWT-SVIDs.

The issuer must also populate `iss` and `iat`, which Anthropic requires and the JWT-SVID spec does not mandate. With those claims present, the remaining work matches the SPIRE path: configuring Anthropic, acquiring and using the token, and scoping the federation rule that matches the workload's SPIFFE ID.